**"Remove from library" for provisioned skills**

"Remove from library" is the menu command that takes a provisioned skill out of a Claude Team or Enterprise organization. An owner opens Organization settings > Plugins & skills, selects the "Inventory" tab, and locates the skill, either by setting **Source** to "Your organization" and **Type** to "Skills" or by searching for its name. The command is behind the menu button at the end of the skill's row. After removal, the skill no longer appears in users' lists in Customize > Skills.